`budget` is the `sessions.create()` parameter to set whenever a Claude Managed Agents session (beta) runs an agent with dynamic workflows on. Workflows are on by default for the `multiagent_20261001` type, so this applies to such agents unless `workflows` was disabled. The Python SDK call below gives the session a limit:

```python
session = client.beta.sessions.create(
    agent=orchestrator.id, environment_id=env.id, async_tools={"type": "enabled"},
    budget={"type": "limit", "max_list_cost": {"amount": "2500", "currency": "USD"}},
)
```

The `amount` string is expressed in cents, so `"2500"` with currency `USD` means $25.